**History and run outcomes for scheduled tasks**

**History**, on the detail page of a Claude Code cloud scheduled task (formerly a routine, in research preview), marks how each finished run ended. A failed run's row ends with **Error**, a cancelled run's row ends with **Cancelled**, and a successful run's row shows neither word. The **Status** filter labels the same three outcomes **Failed**, **Cancelled**, and **Succeeded**. An outcome describes how the session ended, not whether Claude finished the work in your prompt, so open the run and read its transcript.